# Worked example: from probe to approval in the single-agent-loop-kit support-desk example

A developer is following the support-desk runbook in anthropics/single-agent-loop-kit and wants a sense of the token spend before the full nineteen-task baseline eval. She begins with the two paid probe calls, a light task followed by a heavy one, which confirm her credential and model and supply the first real token counts.

```bash
python3 evals/run_eval.py --variant probe --only t08
python3 evals/run_eval.py --variant probe --only t09
```

Her first attempt prints `ERROR` with `APIConnectionError`. The request never left her machine, and the possible causes are a firewall, a proxy or Claude Code's sandbox blocking `api.anthropic.com`. She clears the block, and because she runs Claude Code with sandboxing on, she allows the host there too so that its eval runs do not fail identically. On the retry one line ends in `pass` and the other in `FAIL`. Both endings mean the model answered.

Next she runs the estimator:

```bash
python3 ../../skill/scripts/estimate.py .claude/hillclimb/support-desk probe --tasks 19 --reps 2 --heavy 3
```

The output is a token range for the baseline plus a likely figure that treats three tasks as being as heavy as `t09`. It is rough by design, and estimates based on the finished baseline will be much closer. The number covers eval runs alone, without Claude Code's own reading and editing, and it stays in tokens because prices vary by model.

In Claude Code she replies to the audit check-in and the spending check-in separately. The runbook warns that approving two stops in one message means never reading the first. If Claude Code overshoots a stop, she has the runbook's phrase ready: "stop and give me the check-in for the last step". Continuing past the first change, the fold of a subagent, would bring one check-in per change.